Jonas inherited a sprawling JavaScript front end at a travel booking site, and management wants all of it in TypeScript. His plan so far is a spreadsheet of folders that he will feed to an AI assistant one at a time over several weeks.

The `/batch` command in Claude Code is meant for large migrations like this one:

```
> /batch migrate src/ from JavaScript to TypeScript
```

First, `/batch` interviews Jonas about the migration. It then fans the work out to as many worktree agents as needed, whether dozens, hundreds or more. A worktree agent is an agent running in its own worktree, a separate working directory for the repository. Each agent works in isolation, tests its own changes and creates a pull request independently, so Jonas receives the migration as a set of separate PRs.